A news aggregator's on-call dashboard needs a panel showing which hourly agent launches failed and why. The developer has been inferring failures from gaps in the output folder.

Claude Managed Agents (beta header `managed-agents-2026-04-01`, set automatically by the SDK) records each trigger of a scheduled deployment as a deployment run, and runs can be listed per deployment. In Python, each has a `session_id` or an `error`, and `has_error=True` narrows the list to failures:

```python
for run in client.beta.deployment_runs.list(deployment_id=deployment.id):
    print(run.created_at, run.session_id or run.error.type)

for run in client.beta.deployment_runs.list(deployment_id=deployment.id, has_error=True):
    print(run.created_at, run.error.type, run.error.message)
```

The TypeScript SDK spells the resource `deploymentRuns`:

```typescript
for await (const run of client.beta.deploymentRuns.list({
  deployment_id: deployment.id,
  has_error: true,
})) {
  console.log(run.created_at, run.error?.type, run.error?.message);
}
```

Over raw HTTP, the request is `GET /v1/deployment_runs?deployment_id=...&has_error=true`.